One action at the parent level of a Claude Enterprise tenant switches on the Compliance API for every linked organization under it, claude.ai and Claude Console alike. Who performs it depends on enrollment. With Centralized Management, a parent organization owner uses the API keys page at `admin.claude.com/api-keys`. Without it, the primary owner uses the claude.ai API settings page at `claude.ai/admin-settings/api-access`.